**With outside reads blocked in Claude Code, do I have to approve every flagged shell command by hand, or can auto mode help?**

Auto mode can help under specific conditions. When `permissions.blockReadsOutsideWorkingDirectories` is enabled (Claude Code v2.1.257 or later), some shell commands prompt you, for instance Bash commands the shell parser can't trace. The auto mode classifier is able to review shell commands that would otherwise prompt you, provided two things hold: the session is in auto mode or plan mode, and it connects directly to the Anthropic API. Claude's file tools are a separate matter, as `Read`, `Grep`, `Glob` and `LSP` calls outside your working directories are denied in every permission mode.